**Can I peek at what Picsart Media Studio made before rendering, and get more than one file type out?**

Both appear in the Claude marketplace listing for Picsart Media Studio, under the use called "Preview and Export." The sample prompt reads: "Show me a few frames, then render it as an MP4 and a GIF."

That request has two stages. First the plugin is asked to show a few frames, which serves as the preview. Then it is asked to render the result in two formats, MP4 and GIF. Rendering is repeatable, because every result is an editable scene that you can refine and render again, and results can be saved to your Picsart Drive.